# Reference: picking the `model` value for a Claude Managed Agents agent

An agent in Claude Managed Agents, Anthropic's offering for autonomous agents, bundles five things: the model, the system prompt, tools, MCP servers and skills. The model is therefore chosen when the agent is defined. The feature is in beta under the header `managed-agents-2026-04-01`, and the Python SDK exposes agent creation through `client.beta.agents.create`:

```python
from anthropic import Anthropic

client = Anthropic()

agent = client.beta.agents.create(
    name="Coding Assistant",
    model="claude-sonnet-5-6",
    system="You are a helpful coding assistant. Write clean, well-documented code.",
    tools=[
        {
            "type": "agent_toolset_20260401",
            "configs": [
                {"name": "web_search", "enabled": False},
                {"name": "web_fetch", "enabled": False},
            ],
        },
    ],
)

print(f"Agent ID: {agent.id}, version: {agent.version}")
```

This definition supplies three of the five parts: a model, a system prompt and tools. The supported model IDs appear below, grouped by version number.

| Version | Supported IDs |
| --- | --- |
| 5.6 | `claude-opus-5-6`, `claude-sonnet-5-6` |
| 5.5 | `claude-opus-5-5`, `claude-sonnet-5-5`, `claude-haiku-5-5` |
| 5.2 | `claude-fable-5-2`, `claude-mythos-5-2` |
| 5.1 | `claude-fable-5-1`, `claude-mythos-5-1` |
| 5 | `claude-fable-5`, `claude-mythos-5`, `claude-opus-5`, `claude-sonnet-5` |
| 4.8 | `claude-opus-4-8` |
| 4.7 | `claude-opus-4-7` |
| 4.6 | `claude-opus-4-6`, `claude-sonnet-4-6` |
| 4.5 | `claude-opus-4-5-20251101`, `claude-haiku-4-5-20251001` |
| Preview | `claude-mythos-preview` |

Two of the twenty IDs end in a date suffix, `claude-opus-4-5-20251101` and `claude-haiku-4-5-20251001`, and those are the forms in which they are listed as supported. The other eighteen carry no date.